# Life of an `anthropic_external_key` config: what can change at each stage

An external key config, managed by the Anthropic Terraform provider's `anthropic_external_key` resource, becomes harder to change once workspaces depend on it. The read-only `attachment` attribute shows whether any workspace is using it.

**Stage 1: no workspace uses the key.** The config is `unattached`. The encryption path does not use it, so it is inert and can be deleted. This is the period in which `provider_config` (the key provider's identity and auth coordinates) and `geo` (the data residency geo, for which only `"us"` is supported) can be changed. Two exceptions apply to `provider_config`: a Google Cloud key's provider and `key_name` can never change, and on Claude Platform on AWS (`platform = "aws"`) a change replaces the key.

**Stage 2: a workspace sets the key as its `external_key_id`.** The config is `attached`, and its provider fields are now effectively immutable, because decrypting the existing data requires the config. An edit to `provider_config` or `geo` still shows in the plan as an update, but the API refuses it and the apply fails. An edit to `user_profile_id`, which binds the key to a customer's user profile, plans a replacement. The API refuses to delete the key, so the apply fails at the delete, leaving key and workspace as they were. A different user profile needs its own `anthropic_external_key` resource.

**Stage 3: the workspace is archived.** The restrictions remain. An archived workspace's data stays encrypted under the config, and it still counts toward `attachment`.

**Stage 4: the workspace is deleted.** Deleted workspaces are excluded from the `attachment` count.